`estimated_tokens` is not a billing figure. The Claude API adds this beta field to streamed `thinking_delta` events when a request includes the `thinking-token-count-2026-05-13` beta header, and each number in it is only an approximation of reasoning tokens since the last estimate. Summing the numbers gives a rough running total for showing progress. Any code that needs the token count that is actually billed reads `usage` instead.